**I'm new to this industry. Why would a property manager need AI help with messages? Isn't it enough to answer quickly?**

Speed is only part of the job, as Anthropic's case study on the real estate software company AppFolio explains. Property managers have to keep detailed records of every interaction, understand complex residential histories, and make quick decisions about maintenance dispatch. Even a simple maintenance request might mean checking for duplicate tickets, reviewing the maintenance history, and coordinating vendor schedules, all while communicating clearly and professionally with the resident. Thousands of these interactions happen monthly, so property managers needed a way to scale their response capabilities without losing quality. AppFolio uses Claude in Amazon Bedrock for AI-assisted responses to help with that load.